Three people at a crossword publisher share one clue-checking agent on a server the company runs. The backend developer writes application code, the release engineer lives in shell scripts, and the puzzle editor would rather click than type. The team wonders whether it must build a small web page for the editor and a wrapper for the scripts.

Self-hosted Claude Managed Agents already covers each of them. Code can call the server through the official SDK, through cURL, or through the `ant` CLI, using the server's address as the base URL and a server API key. The editor can use the console on the server itself, which creates agents and runs sessions in a browser. One caveat matters for this team: a session started with the server API key shows up in that console only for administrators.